**Prompt caches and workspaces: shared or separate? And is it the same on every cloud?**

On the Claude API they are separate. Prompt caches are isolated by workspace, so a cache written by requests in one workspace isn't available to requests running in another, even within the same organization. If you move an app to a new workspace, don't expect it to read the old workspace's cache.

The answer isn't the same everywhere. Among cloud platforms, workspace-level isolation of prompt caches applies on some and not on all. If you reach Claude through a cloud platform, check how that particular platform isolates caches before you assume the Claude API behavior carries over.